Two days before a sale, Priya, who runs a pet-supply shop's storefront assistant, wants to flip a setting on the live agent and wonders whether responses will cost more afterward. The commerce-prompt-caching skill in Anthropic's commerce-builder plugin (the `anthropics/commerce-agents` repository) says it depends on whether the setting is "prompt bytes", meaning its value renders into the static system text or the tool list, two spans of the cached prefix. The fields marked `(prompt)` in `commerce_common/config.py` and in the role configs are prompt bytes, and so are `enable_analysis` and `max_items_per_change`, which the merchant tool builder reads. Changing any of them is a redeploy, and the next request misses the cache. Priya should check whether her field is one of these and, if it is, ship the change as a redeploy.